**Defining a general-purpose starter agent on Amazon Bedrock**

Suppose you want a starter agent in Claude Managed Agents on Amazon Bedrock (beta) that runs on the inference profile `us.anthropic.claude-sonnet-5-5`, has the built-in tools of `agent_toolset_20260401`, and finds skills in the sandbox folder `/workspace/skills`. It also needs an IAM role that its sessions can take when they name none. One JSON object covers all of this, with `<system prompt>` standing in for the prompt text:

```json
{"execution_identity": {"role_arn": "arn:aws:iam::111122223333:role/ExampleAgentRole", "type": "aws_role"},
 "model": "us.anthropic.claude-sonnet-5-5",
 "name": "My First Agent",
 "description": "A general-purpose starter agent.",
 "metadata": {"foo": "bar"},
 "skills": [{"path": "/workspace/skills", "type": "sandbox_path"}],
 "system": "<system prompt>",
 "tools": [{"type": "agent_toolset_20260401"}]}
```

Send it as the request body of Create Agent, `POST /anthropic/v1/agents`.